To put the Zoom Video SDK's DLLs beside a Windows application's executable, the common-issues guide of the partner-built Zoom plugin (anthropics/knowledge-work-plugins) offers a post-build event that copies the contents of the SDK's `bin` folder into the output directory.

```cmd
xcopy /Y /D "$(SolutionDir)SDK\bin\*.*" "$(OutDir)"
```

Every DLL in `SDK\bin\` has to be copied over. When those files are missing from the executable's directory, the application fails at runtime with the error "DLL not found".